**Client support for MCP authorization extensions**

OAuth Client Credentials and Enterprise-Managed Authorization, the two authorization extensions for the Model Context Protocol (MCP), both require explicit support from the MCP client. They are never active by default. Support varies from one client to another, and the MCP client matrix gives a full breakdown of which clients support them.